How far can one key reach into members' personal plugin files when a company has several Claude Enterprise organizations under a parent? If the key is bound to the parent and carries `read:org_audit` or `read:compliance_org_data`, it reaches every organization beneath that parent that has Plugins API access. A Compliance API Activity Feed record of each download might be written, but it cannot be counted on. The request chooses which organization's files to fetch by sending that organization's ID in the `organization_id` query parameter.